**I'm writing a style guide for our team's Claude prompts. What rules should the XML chapter contain?**

Two practices cover it for current Claude models, including Claude 4.6 and later and Claude Haiku 4.5.

First, choose tag names that describe their contents, and reuse the same names across all your prompts. If one template wraps its rules in `<instructions>`, the others should use `<instructions>` too.

Second, nest tags whenever the content has a natural hierarchy. A collection of documents is the standard case, with one parent tag and an indexed child for each item:

```xml
<documents>
  <document index="1">...</document>
  <document index="2">...</document>
</documents>
```

Both practices support the purpose of tagging, which is to help Claude parse a complex prompt without ambiguity.